A founder preparing an investor pitch dislikes memorizing commands. She has the Firecrawl plugin installed in Claude Code and would rather type what she wants in an ordinary sentence, the way she would brief an assistant.

She can. Besides slash commands such as `/firecrawl:scrape` and `/firecrawl:search`, Firecrawl's tools can be used directly in conversation. The plugin's marketplace listing names three kinds of request: asking Claude to scrape a URL, to search the web for information, or to gather competitive research across multiple sites. For her pitch, the third fits best, so she could ask Claude to gather competitive research on rival meal-kit companies across their websites. If she later wants one rival's homepage, she can simply ask Claude to scrape that URL.